A repository error in the Claude Tag API, such as `repository_not_available`, always has status `400`. Its origin is a request that contains an added repository entry. "Added" has a precise meaning: the entry is absent from the same list in a current read. The Claude Tag API is in beta, and access is limited to Claude Enterprise organizations.